`block.text` is read only from blocks whose `type` is `:text` when extracting a reply from a succeeded Message Batch result in the Claude API Ruby SDK. The blocks live in `result.message.content`. Ruby's `filter_map` keeps the text of matching blocks and drops the others, and `join` merges the pieces. A succeeded result may be refused or cut off, so check `stop_reason` as well.

```ruby
text = result.message.content.filter_map { |block| block.text if block.type == :text }.join
```